A backend engineer at a telehealth startup is setting up configuration for a new service that reads clinical notes from Zoom. He needs two values before he writes any code: the address that every request starts with, and the location of the machine-readable description of the API.

Both appear in the healthcare reference of the Zoom plugin, a partner-built Claude plugin in Anthropic's knowledge-work-plugins repository. According to that file, `healthcare.md`, the canonical OpenAPI JSON for the Zoom Healthcare API is here:

```
https://developers.zoom.us/api-hub/healthcare/methods/endpoints.json
```

The base URL, which precedes each endpoint path, is:

```
https://api.zoom.us/v2
```

He stores `https://api.zoom.us/v2` as the base and adds a path such as `/clinical_notes/notes` to it. When he wants the original definition that the plugin's file mirrors, he fetches the `endpoints.json` document. For authentication details, the healthcare reference points to a separate file, `authentication.md`.